The header `anthropic-beta: ce-connectors-2026-09-16` must be on every request to the Claude API's Get Connector Request Block endpoint, which retrieves an organization's block on one directory connector. A request that omits it returns `404`, exactly as if the endpoint did not exist. The endpoint belongs to the Connectors API, which is in beta and available to Claude Enterprise organizations only, not to Claude Platform (Claude Console) organizations or to organizations with HIPAA readiness enabled.